**Where do I start when I have to cut Claude API spend?**

*My instinct is to drop to a smaller model today and tidy up caching and prompts some other week. Any reason not to?*

Reverse that order. Begin with the free wins, the levers that lower cost with no loss of output quality: prompt caching, input-token hygiene, loop hygiene, output-token hygiene and batch processing. Leave the tradeoffs for last. Those are budgets, effort, model choice and multi-model architectures, and each exchanges cost for intelligence. The sequence matters because going too far on a tradeoff costs you quality that the free wins would never have touched. Moving to a smaller Claude model is model choice, so it comes after the caching and prompt work.